`ant messages create` is the Anthropic CLI (`ant`) command that sends a message to Claude from the shell. The request body is built from flags: `--model` names the model, `--max-tokens` sets the token limit, and `--message` supplies a message.

```sh
ant messages create --model claude-opus-5-6 --max-tokens 1024 --message '{role: user, content: "Hello"}'
```

The `--message` value here uses relaxed-YAML syntax with unquoted keys, which `ant` accepts for structured fields alongside strict JSON. The flag is repeatable, and each use appends one message.